# Questions about `guardrail.trace` events in the Claude apps gateway

These answers apply to an Amazon Bedrock upstream of the Claude apps gateway that sets `guardrail_trace: true`, available with Claude Code v2.1.314 or later on the gateway server.

**When is an event written?** The audit log gets a `guardrail.trace` event if a guardrail filter fired or if the guardrail's action is `INTERVENED`. Look up one developer's events with `email` or `sub`.

**Why is `filters` empty?** The list has no entries when AWS sends no filter detail. A streamed request can also yield several events, one of which may have an empty list, so collect all events with the same `request_id` before drawing a conclusion.

**Was the prompt or the reply flagged?** `filters[].side` says `input` or `output`. `filters[].guardrail` is the guardrail's ID, and `filters[].policy` names the Bedrock policy and list, for example `sensitiveInformationPolicy.piiEntities` or `contentPolicy.filters`. Fields such as `action`, `name`, `type`, `confidence`, `filterStrength`, `score` and `threshold` can appear too. At the top level, `upstream` identifies where the reply came from and `action` holds the guardrail's action.

**Does the log show the words that matched?** No. The matched text is left out, and so is the `match` field of Bedrock's trace.

**Can the developer read the trace in the response?** No. The gateway removes Bedrock's trace data from streamed and non-streamed replies alike.

**Why did a client start getting 400?** An upstream with `guardrail_trace` set answers 400 when the `/v1/messages` request body contains an `amazon-bedrock-*` field.